Posting a pull request review to GitHub depends on the user's confirmation in the `review-pr` command of the anthropics/claude-cookbooks repository. Once the review has been shown, the user decides whether it gets posted and also picks the action, which can be APPROVE, REQUEST_CHANGES or COMMENT. Without that confirmation the posting step does not apply. To put both questions to the user, the command directs Claude to the AskUserQuestion tool.